**Showing contracted rates instead of list price**

An organization with contracted per-model rates and a discount multiplier can have Claude Code's cost figures use those terms rather than list price. The contracted numbers then apply to telemetry cost figures, the status line and `/cost`. The managed setting that does this is `modelPricing`, available since Claude Code 2.1.243.